Claude Platform OAuth, which supplies the Claude sign-in button and the Linked billing button, is a Beta Service. That status means prerelease software. For as long as the beta runs, its endpoints can change, and so can its parameters and its behavior. It might not be suitable for production use, a warning that covers an application adding "Sign in with Claude" as much as one adding "Link your Claude organization".